**Sequential is safer for evals, surely?**

*I've kept my Python eval for our Claude app strictly one case at a time to stay clear of rate limits. It's slow, so we rarely run it. Is that just the price?*

It doesn't have to be. Running cases concurrently brings a full pass down from hours to minutes, and fast turnaround is what makes iterating on results practical. Handle the rate limit by bounding in-flight requests, for example with an `asyncio.Semaphore` set near your account's rate limit:

```python
sem = asyncio.Semaphore(limit)  # limit: near the account's rate limit

async def bounded(case):
    async with sem:
        return await run_case(case)  # your own run-and-grade function
```

Pair it with capped, jittered backoff for any 429 or overloaded errors.